**Q: Enterprise Data Controls on Claude Platform: own application, or bundled with something?**

Bundled. On Claude Platform, the application for Enterprise Frontier Safeguards (EFS, in beta) in the Verification Portal also covers Enterprise Data Controls. The same application can cover a third item, a data retention exemption for Covered Models, which are the models that require data retention. With the exemption, an organization can use supported Covered Models under Legacy zero data retention (Legacy ZDR). That third item is included only for an organization that already has Legacy ZDR, and the exemption doesn't turn Legacy ZDR on.